**The operator service account must match the app that was linked**

An operator service account authenticates an app's requests in linked billing (Claude Platform OAuth, beta), and it can bill a customer only when it belongs to the app that this customer linked through. The alternative credential is the access token of that connection. Either way, the request has to name the user profile that the customer linked. A service account from a second app of yours receives 403 `user_profile_billing_not_authorized` if the customer hasn't linked through that second app. Fix the request, because creating a new connection changes nothing.